Supermetrics Marketing Analytics gives Claude a set of management tools, each with a name beginning `manage_`. They are `manage_campaign`, `manage_social_media`, `manage_dashboards`, `manage_business_context`, `manage_audits_and_monitors` and `manage_user_and_team`. The plugin is listed in the Claude marketplace, where it is described as a way to analyze and manage ad campaigns and social media, and these six tools are part of its published tool list.